A product lead at a sales software company has to justify letting her team use automatically written instructions for their AI feature. Her director asks whether any real company has gained speed this way without hurting quality.

One published case is ZoomInfo, a go-to-market platform featured in Anthropic's May 20, 2024 announcement of the prompt generator, the Anthropic Console feature in which Claude writes prompt templates from a task description. ZoomInfo uses Claude to make actionable recommendations and drive value for its customers.

According to that announcement, ZoomInfo's use of prompt generation helped significantly reduce the time it took to build an MVP, or minimum viable product, of its RAG (retrieval-augmented generation) application. Output quality improved at the same time. The product lead can cite both results, noting that they are Anthropic's account of one customer's experience.